**FFmpeg flags for Zoom Video SDK raw PCM audio**

`-f s16le`, `-ar 32000` and `-ac 1` are the three FFmpeg and FFplay flags that the Zoom plugin's raw audio capture guide explains for audio captured with the Zoom Video SDK on Windows. The guide is part of Anthropic's knowledge-work-plugins repository. `-f s16le` declares signed 16-bit little-endian PCM, which is uncompressed audio. `-ar 32000` sets the sample rate to 32000 Hz. `-ac 1` means mono, and `-ac 2` takes its place for stereo.

```cmd
ffplay -f s16le -ar 32000 -ac 1 audio.pcm
```